An engineering manager distrusts the reports his company writes about rivals, because they always make the other products sound terrible and his team keeps losing deals to them anyway. The competitive-brief skill in the product-management plugin from Anthropic's anthropics/knowledge-work-plugins repository addresses this in its Strengths and Weaknesses section.

For each competitor, the skill tells Claude to cover strengths, meaning where the competitor genuinely excels and what customers praise, and weaknesses, meaning where it falls short and what customers complain about. The instruction to Claude is explicit: "Be honest and evidence-based — do not dismiss competitors or inflate their weaknesses."

Customer opinion appears on both sides of the assessment, and the skill's research step includes customer reviews and ratings on G2, Capterra and TrustRadius. He can request the analysis with `/competitive-brief` and the rival's name.